# Worked Example: Joining a Meeting in Zoom's Client View

Client View is the full-page option of the Zoom Meeting SDK for Web. The Zoom plugin in Anthropic's knowledge-work-plugins repository gives this complete example in its Meeting SDK web reference:

```javascript
import { ZoomMtg } from '@zoom/meetingsdk';

// Check system requirements
console.log(ZoomMtg.checkSystemRequirements());

// Preload WebAssembly for faster init
ZoomMtg.preLoadWasm();
ZoomMtg.prepareWebSDK();

// Initialize and join
ZoomMtg.init({
  leaveUrl: '/meeting-ended',
  disableCORP: !window.crossOriginIsolated, // Disable if no COOP/COEP
  success: () => {
    ZoomMtg.join({
      meetingNumber: '123456789',
      userName: 'User Name',
      signature: signature, // From auth endpoint
      userEmail: 'user@example.com',
      passWord: 'meeting-password',
      success: (res) => {
        console.log('Joined meeting');
        ZoomMtg.getAttendeeslist({});
        ZoomMtg.getCurrentUser({
          success: (res) => console.log('Current user:', res.result.currentUser)
        });
      },
      error: (err) => console.error('Join error:', err)
    });
  },
  error: (err) => console.error('Init error:', err)
});
```

Three calls come before initialization. The code logs the result of `checkSystemRequirements()`, preloads WebAssembly with `preLoadWasm()` so that init runs faster, and then calls `prepareWebSDK()`.

`ZoomMtg.init()` receives a `leaveUrl`, a pair of `success` and `error` callbacks, and `disableCORP`. COOP and COEP are the `Cross-Origin-Opener-Policy` and `Cross-Origin-Embedder-Policy` headers. Because the option is written as `!window.crossOriginIsolated`, it evaluates to true on a page that lacks those headers.

The join is nested inside init's `success` callback, so it runs only after initialization has succeeded. Its fields are `meetingNumber`, `userName`, `signature`, `userEmail` and `passWord`, along with its own `success` and `error` handlers. The signature comes from the auth endpoint, a backend that the SDK requires. The capital W in `passWord` belongs to Client View; Component View, the embeddable alternative, writes `password`.

Once the join succeeds, the example calls `ZoomMtg.getAttendeeslist({})` and then `ZoomMtg.getCurrentUser()`. The latter's callback finds the current user at `res.result.currentUser`.